The `xhigh` and `max` effort levels carry a side effect on Claude Sonnet 5.5: once a task is finished, the model can start further rounds of review on its own initiative, using more time and tokens. A ready-made prompt keeps that work on the task. It appears in the Prompting Claude Sonnet 5.5 guide under "Thoroughness at `xhigh` and `max` effort", and it goes into your system prompt.